Anthropic reaches a customer's Amazon S3 bucket through roles that the customer has created, and the bucket is encrypted with a key that the customer has also created. Bucket, key, and roles all sit in the customer's cloud account. Together they make up the Amazon S3 form of customer-owned storage in Enterprise Frontier Safeguards (EFS), which is in beta.